A developer planning an integration for plugin administration in Claude Enterprise has 18 endpoints to account for. Sorted by resource, they deal with plugins, plugin versions, installation settings, shares, and plugin marketplaces. Marketplace calls begin with `/v1/organizations/plugin_marketplaces`, and calls for the other four resources begin with `/v1/organizations/plugins`. This set of five resources makes up the Plugins API.